**From a list of partial summaries to one returned string (Python)**

Once every chunk of a long legal document has its own summary, a single request to the Claude API turns them into the overall result. That request holds one user message, and its system prompt reads "You are a legal expert that summarizes notes on one document." The answer is read with `next(block.text for block in response.content if block.type == "text")`, which yields the first text-type block. Inside the user message, the partial summaries are concatenated with no separator and marked off by `<chunked_summaries>` tags, as this shortened prompt shows:

```python
final_summary_prompt = f"""
<chunked_summaries>
{"".join(chunk_summaries)}
</chunked_summaries>
"""
```